**How many items fit in a `system.message`?**

*I have several separate notes to add as system context in a Claude Managed Agents session. Do I merge them into one string, or can one event hold several pieces? Any cap?*

One event can hold many. The `content` field of a `system.message` event, which appends system-level context to the session, accepts 1 to 1000 text items. Each has the form `{"type": "text", "text": "..."}`. An empty list falls below the minimum of one. Here is a two-item event in the Python SDK:

```python
client.beta.sessions.events.send(
    session.id,
    events=[{
        "type": "system.message",
        "content": [
            {"type": "text", "text": "Use metric units."},
            {"type": "text", "text": "Keep replies brief."},
        ],
    }],
)
```

The event needs a supported primary model, for example Claude Haiku 5.5.